**`run_agent` for the lead in the async subagents pattern**

`run_agent` is a function defined in the Claude Cookbook recipe "Async multi-agent orchestration" (published June 8, 2026), which runs on the Anthropic Python SDK and asyncio. In the dynamic spawn pattern, it starts the lead agent with the shared message hub, the name `"lead"`, a short system prompt, a first user turn and a combined tool list. `SUBAGENT_TOOLS` contributes `create_subagents`, `get_status` and `kill_subagents`, while `BASE_TOOLS` contributes the messaging tools that every agent gets.

```python
return await run_agent(
    hub,
    "lead",
    system="You are the lead.",
    first_user_turn=...,  # plain-language orchestration instructions
    tools=[*SUBAGENT_TOOLS, *BASE_TOOLS],
    extra_dispatch={
        "create_subagents": _create,
        "get_status": _status,
        "kill_subagents": _kill,
    },
)
```